Claude Fable 5.2, Claude Fable 5.1, and Claude Fable 5 all work with the browser use tool on Amazon Bedrock (bedrock-runtime) and on Claude Platform on AWS. That tool is the Messages API toolset through which Claude reads and interacts with webpages in a browser your application runs. Microsoft Foundry (hosted on Azure) offers the same tool but lists no Claude Fable model for it; the models supported there come from the Opus, Sonnet, and Haiku families.